**A skill stops working after a copy and paste**

Priya maintains a release-notes skill for her team's Claude Code setup. After she pastes a command from a chat message into the skill file, invoking it prints `No shell command in /release-notes was run`, although the line looks normal in her editor.

The cause is an invisible character. A skill or command file can hold dynamic context commands, written as `` !`<command>` ``, which run through Claude Code's Bash or PowerShell tool. The message `No shell command in <name> was run` means one of those commands contains a character that the tool refuses. Both tools refuse a raw control character other than a tab or newline. The PowerShell tool also refuses U+FEFF and U+180E, so on PowerShell Priya has those two extra characters to look for. Removing the refused character from the file is the fix.